**Not asking the server again on every turn**

A birdwatching app relies on a sightings server that a local club hosts on modest hardware. The developer would like a conversation to fetch the server's capabilities once, without maintaining a saved copy by hand.

The MCP connector (beta) in the Claude API's Messages API does this for remote Model Context Protocol (MCP) servers. Under `mcp-client-2026-09-15` or `mcp-client-2026-11-21`, the API records the tools a server returns in an `mcp_tool_listing` block at the start of the response. On the next turn it uses that recorded list and skips asking the server, on two conditions: the assistant message goes back unchanged, listing block included, and the request carries the same MCP beta header.

In Python, where `first` is the earlier response and `messages` is the history:

```python
messages.append({"role": "assistant", "content": first.content})
messages.append({"role": "user", "content": "Any herons this week?"})
```

The follow-up call repeats the `betas` value used for `first`.